**`Anthropic.Helpers.Beta` and the C# thread helper**

`Anthropic.Helpers.Beta` is where the C# SDK defines `client.Beta.Messages.Thread(...)`, an extension method available from `Anthropic` 13.2.0. It returns the helper for message threads, a beta feature in which the Claude API stores a conversation briefly so that later requests send only new messages. Its argument, `ThreadCreateParams`, requires `Messages`; a conversation with no history yet passes an empty collection.

```csharp
using Anthropic.Helpers.Beta;

var thread = client.Beta.Messages.Thread(new ThreadCreateParams { ..., Messages = [] });
await thread.Send(...);
```